For a `wag` credential whose API record was saved ahead of a rollback, the rule in self-hosted Claude Managed Agents is to leave it alone, along with the vault that holds it. A `wag` credential is what gives an agent MCP server access through workload authorization grants (beta). The rule holds even when an error says to delete the credential. Deleting or archiving either one makes running sessions call the MCP server with another credential or none.